Content on a textbook page can be dropped from adapted lesson materials for two different reasons: it falls outside the named standard, or it doesn't reproduce clearly. A "Careers in Geology" box illustrates the first reason, and a small inset map missing from a redrawn plate boundary diagram illustrates the second. Both omissions were reported in the note that Claude Opus 5.5 returned with its files in the Claude Cowork plate tectonics example from Claude Academy.